Amara is writing the data layer for an internal dashboard at a publishing house. Her code stores JSON from several services in one table, and she wants a dependable name and label for the record that comes back when she looks up an agent run on AWS.

The lookup is Get Session (Amazon Bedrock) in the beta Claude API, called as `GET /anthropic/v1/sessions/{session_id}`. It returns a `BetaManagedAgentsBedrockSession` object, which represents a Managed Agents `session` on Amazon Bedrock. The object labels itself through its top-level `type` field:

```json
{
  "id": "sesn_011CZkZAtmR3yMPDzynEDxu7",
  "type": "session"
}
```

This excerpt omits the other fields. Amara names her own record type after `BetaManagedAgentsBedrockSession` and routes on the top-level `type`. She reads it at the top level because nested objects in the sample response have their own `type` values, such as `agent` and `s3_mount`.